**Q: Did Anthropic write AI Fluency for Builders entirely in-house? I'd like to know whether working engineers had any input before I recommend it to my team.**

It was a joint effort. Anthropic, the frontier AI safety company that makes Claude, created AI Fluency for Builders in partnership with CodePath. CodePath is a nonprofit that is reprogramming computer science education to create the first AI-native generation of builders. As for practitioner input, this Claude Academy course draws on research with engineers and product builders about their actual needs, concerns and aspirations for adopting AI.